A personal key is the type of Claude Developer API key that acts as you and carries your roles. It can be used either in a single workspace or across the workspaces where your role allows API use. Its life is bound to your membership: once you leave the organization, or someone removes you from it, the key stops working.